**Q: An artifact made inside a conversation expires when the conversation does, right? We set custom retention on Claude Enterprise and use the new unified experience.**

In general, no. In the new unified Claude experience (Chat and Cowork unified), artifacts follow your organization's retention periods for private and shared artifacts, or your period for all data. They don't follow the conversation's period, even when Claude created them in a conversation.

Two exceptions apply. These retention periods don't delete artifacts that were published with a public link. Some artifacts, such as Research reports and artifacts in some older conversations, are deleted with their conversation instead.